No token appears anywhere in a PHP definition of a Claude Managed Agents agent that uses GitHub's MCP server, because credentials go in a vault, a separate object holding them. The definition supplies a name and URL through `BetaManagedAgentsURLMCPServerParams::with()` and repeats the name in `BetaManagedAgentsMCPToolsetParams::with()`. On model `claude-opus-5-6`, the result is the agent named 'GitHub Assistant'. These are beta classes, and Claude PHP SDK versions before 1.0.0 require a `type:` argument on most `::with()` calls.

```php
use Anthropic\Beta\Agents\BetaManagedAgentsMCPToolsetParams;
use Anthropic\Beta\Agents\BetaManagedAgentsURLMCPServerParams;

$github = BetaManagedAgentsURLMCPServerParams::with(
    name: 'github',
    url: 'https://api.githubcopilot.com/mcp/',
);

$agent = $client->beta->agents->create(
    name: 'GitHub Assistant',
    model: 'claude-opus-5-6',
    mcpServers: [$github], // no auth here
    tools: [BetaManagedAgentsMCPToolsetParams::with(mcpServerName: 'github')],
);
```